Claude Code's metrics logging affects what zero data retention (ZDR) covers. With it enabled, productivity data, such as usage statistics, is exempted from ZDR and may be retained. Claude Code itself is ZDR eligible, either on pay-as-you-go API keys from a Commercial organization with a Legacy ZDR arrangement or through ZDR for Claude Code on Claude Enterprise, but that eligibility does not extend to this productivity data.